"If a script inside the container goes wrong, can it tamper with the thing driving the agent?" asks a developer building a log-triage assistant for a mobile carrier.

Claude Managed Agents (beta) separates those parts by design. The sandbox is where `bash` and the file tools run. The agent loop, the session history, and vault secrets are all kept outside it.

The agent loop runs on Anthropic's servers, and three things you set limit it: the tool set, the permission policies, and the budget. A budget's amount is given in cents, so "500" means $5. For the triage assistant, the developer picks the few tools it needs, sets permission policies for them, and chooses a budget. These settings lower risk without removing it.